A code reviewer flags a music-royalty agent because its history holds many stale one-turn reminders, and suggests filtering them out before each call. The developer declines, with good reason.

Those reminders are turn-scoped system messages (`role: "system"` with `"clear_at": "next_user_message"`), in beta in the Claude Messages API under the header `mid-conversation-system-clear-at-2026-08-21`. After a later user message appears they are cleared: the model no longer receives their text and they cost no input tokens, so removing them saves nothing.

Keeping them means earlier messages never change, which pays off twice. The prompt cache, which reuses an unchanged prefix of the conversation, keeps matching. On models with preserved thinking, the thinking blocks in later assistant turns also stay valid. On those models, dropping or editing a cleared message makes every later thinking block fail the prefix check, and the request can get a 400 error.